Shorter waits and real-time replies in applications such as customer support chatbots were among the aims Anthropic named when it let Claude 3 models work with external tools and APIs at general availability on May 30, 2024. The company said the result would be smoother, more natural conversations. The feature it built in for this purpose was tool use with streaming.